A router that picks among several Claude models needs a check before attaching the thinking-off setting meant for Claude Sonnet 5.5. The Claude API responds with a 400 if that setting reaches a different model, such as Claude Opus 5.6, or if effort is `xhigh` or `max`. Such requests should carry no `thinking` parameter at all. Only calls to Sonnet 5.5 at effort `high` or lower may include `thinking: {type: "between_tools"}`.